The Tinyphone plugin for Claude, which limits a kid's or a parent's iPhone to chosen apps, includes a connector and a set of skills. The connector is named Tinyphone and connects to `mcp.tinyphone.app`. The skills shown in the marketplace listing include `tinyphone-cannot-do`, `tinyphone-compare`, `tinyphone-family-members`, `tinyphone-focus-phone`, `tinyphone-guided-access` and `tinyphone-lost-phone`, each of which covers one topic.